Time to first visible output and whole-task time are separate latency measures in a Claude API application, and a candidate change can improve one while hurting the other. When whole-task time is the target and first visible output is also being watched, the latter is a second wait. The owner can set a worst acceptable value for it. Absent such a value, the assumption is that the second wait stays no worse than today.